For Claude to keep working on a pull request after `/ship` runs in Claude Code (this follow-up is called a watch), both `git commit` and `git push` must be allowed. What can block them, or block opening the pull request, is a deny rule like this one:

```
Bash(git push *)
```

You can commit, push, or open the pull request by hand, provided that the person who set the rule agrees. That doesn't cover the watch, so a rule against either git command has to be removed before the next `/ship`.